The Claude Tag API gained the ability on December 3, 2026 to read and replace two things in an Access bundle: its GitHub repositories and its plugins. The endpoints were released in beta for Claude Enterprise organizations, and they are used with this beta header:

```
experimental-claude-tag-2026-10-21
```

Separate documentation topics describe managing a Claude Tag Bundle's repositories and managing its plugins.